**Three workflow runs shared one Claude Managed Agents session. How do I split the tokens between them?**

Group by thread. Each thread of a workflow run (dynamic workflows, beta) carries that run's `workflow_run_id`, so the steps are:

1. List the session's threads.
2. Pass each response's `next_page` as `page` until `next_page` is `null` or missing.
3. Skip any thread that has no `usage`.
4. Add up the token counts in `usage` for the threads with each run's `workflow_run_id`.

Finished runs can be counted the same way. The list includes archived threads, whose status is `terminated`, so don't filter those out. SDK names vary: Java uses `workflowRunId`, PHP uses `workflowRunID`, and C# and Go use `WorkflowRunID`.